**Loading a plugin without its mod code in Claude Code**

A policy mod may want to drop only the hooks module of a user's plugin, the part that makes it a mod, and let the remainder load. On Claude Code v2.1.326 or later, its JavaScript `plugin.register` hook does so by forwarding the event with an empty `modules` array:

```javascript
if (e.provides) return next({ ...e, provides: { ...e.provides, modules: [] } })
```

The object being edited groups the plugin's parts by kind and is exposed as `e.provides`.